# Edge cases to design for in a research assistant's answer view

A Swift research assistant that shows Claude's web searches alongside its prose has several states beyond "loading" and "done". These notes apply to Claude for Foundation Models, the beta package that connects Claude to Apple's Foundation Models framework on iOS 27, macOS 27, visionOS 27 and watchOS 27.

**A segment with no text.** The view walks the `segments` of each `Transcript.Response` entry. Server tool calls sit among them as empty text segments, which marks where each call occurred. Check `entry.claudeServerToolActivity(for: segment)` first. It returns a `ClaudeServerToolActivity`, the record of one call, or `nil` for any other segment, which is then handled with `if case .text(let text) = segment { print(text.content) }`.

**A call whose result is elsewhere.** Suppose the model also invokes one of the app's client-side tools in that turn. The server tool's result may then land in a later response, and the method above hands back a call lacking an `outcome`. To connect the two, consult `session.transcript.claudeServerToolActivities`, the only place where they are paired.

**No answer because the service is busy.** HTTP 429 (rate limit) and HTTP 529 (overloaded) both reach the app as `LanguageModelError.rateLimited`. Typical responses are a retry control, a queued request, or handing this one turn to `SystemLanguageModel`.

**No answer in time.** Exceeding the configured timeout produces `.timeout`.

**Too much input.** Two different paths exist. HTTP 413, and an invalid request with `context` in its error message, become `.contextSizeExceeded`. The usual prompt-too-long error skips that mapping and is thrown as a type that the package doesn't make public, so the view needs a general `catch` to display it, using `localizedDescription` for the API's message.